**`allowed_callers` on computer use and text editor tools**

`allowed_callers` is an optional array on the `computer_20251124`, `text_editor_20250124` and `text_editor_20250429` tool definitions in the Claude API's beta Messages API. Its elements come from four accepted strings: `"direct"`, `"code_execution_20250825"`, `"code_execution_20260120"` and `"code_execution_20260521"`. The same four values apply to all three tool versions.

```json
{
  "type": "text_editor_20250429",
  "name": "str_replace_based_edit_tool",
  "allowed_callers": ["direct", "code_execution_20260521"]
}
```